Most turns in a home-renovation advisor are simple, such as which primer suits plaster. Occasionally a homeowner asks for a full sequencing plan across several trades. The developer raises the top-level effort setting on the Claude API request for those hard turns and lowers it afterwards, and the turns around each change are slow to start.

A top-level effort change is a change to a request setting, and changing a request setting can restart the prompt cache, which otherwise spares a call from reprocessing the conversation so far.

Per-message effort is the form to use instead. It is append-only: the new effort level arrives with what is being added to the conversation, and the top-level setting stays steady. Effort is also a tradeoff lever for latency, so the advisor's eval (its graded test cases) should still confirm the levels chosen. Availability and parameters come from the current documentation.